`gatewayInternalNetworks` is a key in Claude Code managed settings, which an organization deploys to developer machines. If its value is invalid and comes from the highest managed source on the machine, the `/login` command refuses new cloud gateway sign-ins on that machine until the value is fixed. The `/status` command in the Claude Code CLI shows which managed source was selected, and `claude doctor` lists each invalid entry with its source and field.